**An unset `prefix_mismatch_behavior` in production**

`thinking.block_binding.prefix_mismatch_behavior` is the Claude API setting (beta header `thinking-binding-controls-2026-08-01`) for thinking blocks that fail the prefix check because earlier content changed. Leaving it unset in a live app on a model with preserved thinking calls for monitoring: watch production traffic for failing thinking that reached Claude. The other approach treats each failure as an error to manage. Log every 400 that says "The block is bound to a different conversation", and handle it in code so the conversation continues.